**Q: After a suspected breach of our MCP tunnel on Claude Platform, I stopped the containers. A teammate says I also have to "detach" the servers. What does that involve?**

Detaching means removing references to the upstream MCP servers, the ones behind your tunnel, from the places where you use them on Claude Platform. There are two such places.

For Managed Agents, remove the upstream MCP servers from any Managed Agent sessions that use them. For the Messages API, stop passing their URLs in the `mcp_servers` block of your requests.

In the breach response for MCP tunnels, which are in research preview, this is the second step. It follows stopping the tunnel stack and comes before archiving the tunnel. If you use both Managed Agents and the Messages API with those servers, handle both.